`STATIC_GREETINGS_AND_GENERAL` is a Python string constant in `config.py` of Anthropic's example Claude customer support chatbot. It supports the greeting and general guidance task by wrapping company background, products, business hours and the customer service number in `<static_context>` tags. An excerpt:

```python
STATIC_GREETINGS_AND_GENERAL = """
<static_context>
Acme Auto Insurance: Your Trusted Companion on the Road

Acme Insurance offers the following products:
- Car insurance
- Electric car insurance
- Two-wheeler insurance

Business hours: Monday-Friday, 9 AM - 5 PM EST
Customer service number: 1-800-123-4567
</static_context>
"""
```

It is one subsection of a complex prompt written one task at a time, which eases debugging because individual parts can be adjusted quickly.